**Q: Is there a hook for swapping the text that gets displayed for a message? And how do I leave most of it untouched? I'm using the TypeScript Agent SDK.**

`MessageDisplay` is the hook for that. Its input includes a `delta` string, and the optional `displayContent` string in your `hookSpecificOutput` is displayed in place of that delta.

```typescript
return {
  hookSpecificOutput: {
    hookEventName: "MessageDisplay",
    displayContent: input.delta.toUpperCase(),
  },
};
```

In this snippet, `input` is the hook's `MessageDisplayHookInput`. To show the original text, the TypeScript Agent SDK gives you two options: leave `displayContent` out, or return the delta unchanged.